**Glossary: six terms for implementing Claude's computer use tool**

These entries describe `computer_toolset_20260801`, the Anthropic-defined client toolset that gives Claude screenshot, mouse and keyboard control of a desktop. Your application runs every call. The tool isn't currently available in Claude Managed Agents, and Claude Opus 4.7, Claude Opus 4.6, Claude Sonnet 4.6 and Claude Opus 4.5 support computer use only through the `computer_20251124` version, which requires a beta header.

**Member tool.** One of the 17 actions in the toolset, such as `screenshot`, `left_click`, `type` or `zoom`. A call arrives as a `tool_use` block whose `name` is the member and which carries `"toolset_name": "computer"`.

**Schema-less tool.** A tool whose input schema you do not supply. Other tools need a schema from the developer, but the computer use schema is built into Claude's model and cannot be modified. The entry `{"type": "computer_toolset_20260801"}` in `tools` is a complete declaration.

**Display.** The screen that Claude looks at and acts on. You either connect to one that already exists or create a virtual one.

**Xvfb.** X Virtual Framebuffer, the typical technology for creating that virtual display. Similar technologies also work.

**Action handler.** A function in your code that performs one kind of action. An implementation needs a handler for each action type that Claude might request. The block's `name` selects the handler, and the block's `input` supplies its arguments.

**Agent loop.** The last piece to build. It wraps the action handlers and the code that processes tool calls, sends the results back to Claude, and repeats. It ends when a response arrives with no member tool calls in it.

The usual build order is display, handlers, call processing, then the loop. The Python and TypeScript SDKs also offer a computer toolset class, in beta, as an alternative to handling the calls yourself.